When many agents each process a contract, one of them may fail, and the useful outcome is a finished run that marks the gap. To ask for this in Claude Managed Agents (beta), tell the agent: "One agent failing must not fail the run. List a contract whose agent failed as not covered." The sentences belong in the system prompt of an agent with dynamic workflows enabled, with "contract" swapped for the items in its domain.